**Any harm in setting `omitResource` on all our managed MCP servers in Claude Desktop on 3P, just to avoid sign-in errors?**

Yes, so don't apply it broadly. The boolean `oauth.omitResource` in a `managedMcpServers` entry makes sign-in send no OAuth `resource` parameter, and it's meant only for cases where your identity provider rejects that parameter.

Normally `resource` carries the URL that the server publishes and ties the token to that server. Once it's gone, `scope` is the only thing that says which API the token is for. A scope that names another app is accepted, and the MCP server then receives a token meant for that other app. Where you do need the setting, check that `scope` names this server's app. For Entra ID, write the scope in full, as in `api://<app-id>/<scope>`.